Before a Model Context Protocol (MCP) client runs a tool, it can ask the server which tools exist. The answer is a `tools` array, and each entry in a sample response has a `name`, a `title`, a `description` and an `inputSchema`. That response is marked `"resultType": "complete"`, names the server under `io.modelcontextprotocol/serverInfo` in `_meta`, and may be cached for five minutes (`"ttlMs": 300000`, `"cacheScope": "public"`). In protocol version `2026-07-28`, the client obtains it by sending the standard `_meta` fields in `params` with `"method": "tools/list"`.